**Q: My understanding is that with Claude Code you work out the product as you go, making decisions inside each coding session. Is that what Anthropic recommends for an MVP?**

No. According to Anthropic's "The Founder's Playbook: Building an AI-Native Startup," Claude Code becomes the primary MVP build tool once architecture and scope are defined. From then on you use it to generate, test, debug and iterate on the codebase. The guide says to treat each session as the execution of product decisions you have already made, and not as an opportunity to throw in new ones. It states the aim this way: "The goal is a codebase whose structure you can explain, not just a codebase that runs."